A new security engineer at a cruise line has to write the first rule set for deciding which Claude plugins a person should inspect.

The Plugins API lists each plugin's `reach` (how far it reaches on members' machines and beyond) and `content_scan` (its scan result). Flag a plugin when any of these holds:

- `reach` is `remote`, as with a declared MCP server or CLI.
- `content_scan.assessment` is `fail`, `unknown` or `warn`. A `warn` can also be a failed scan allowed in claude.ai, so omit it only if you accept all of those.
- `content_scan.status` is `errored`, which leaves no `assessment`. A `null` `reason` stays while the compliance configuration that prevented the scan is in place, so the plugin is flagged on every run.

The API needs an Enterprise Admin API key and serves Claude Enterprise organizations, not Claude Console or HIPAA-readiness organizations.